**I assumed "evaluation end" events only follow a real grading round. Yet I interrupted my Managed Agents session while the agent was still drafting and got one anyway. Why?**

That assumption doesn't hold for interrupts. Claude Managed Agents (beta) emits `span.outcome_evaluation_end` with `result: "interrupted"` whenever a `user.interrupt` arrives while an outcome is active, even if evaluation hadn't started. An outcome is the task and rubric you set with `user.define_outcome`, and it counts as active while the agent is working, before the grader has scored anything. In that case the event's `outcome_evaluation_start_id` is an empty string.

One exception applies: an interrupt sent while the session is paused at its session budget is accepted and ignored. It produces no `interrupted` result, and the outcome stays active.